**Users can paste whole transcripts into our app, and some of them are enormous. Is there a dry run on the Claude API that tells me how large the input is before I commit to the call? We're on TypeScript.**

Yes. The TypeScript SDK, `@anthropic-ai/sdk`, has a token counting method, `client.messages.countTokens`. You hand it the request you plan to make, and it returns an object whose `input_tokens` field is the number of input tokens that request would consume. The real request stays unsent until you call `client.messages.create` yourself, so you can check the number first and decide what to do with an oversized transcript.

```typescript
import Anthropic from "@anthropic-ai/sdk";

const client = new Anthropic();

const countResponse = await client.messages.countTokens({
  model: "claude-opus-5-6",
  system: "Summarize meeting transcripts as action items.",
  messages: [{ role: "user", content: transcript }],
});

console.log(countResponse.input_tokens);
```